Managing AI model quotas across different cloud platforms is how Coinbase optimizes performance and cost in its Claude deployment, Anthropic's case study says. The same multi-cloud setup is credited with high availability, effective load balancing, and security enhanced through redundancy. In the judgment of Coinbase Senior Engineering Manager Varsha Mahadevan, Anthropic's multi-cloud solution went beyond the company's performance benchmarks and satisfied every one of its security requirements.